**Do I have to copy Okta's signing keys into Anthropic by hand so it can verify my workload's tokens?**

No. A federation issuer for Okta in Claude API Workload Identity Federation uses discovery mode. You provide the URL of your Okta custom authorization server and set the `jwks` type to `discovery`:

```json
{
  "name": "okta-prod",
  "issuer_url": "https://acme.okta.com/oauth2/aus1a2b3c4d5e6f7g8h9",
  "jwks": { "type": "discovery" }
}
```

Anthropic reads Okta's `.well-known/openid-configuration` discovery document, finds the `jwks_uri` advertised there, and fetches the JSON Web Key Set (JWKS) from that address. Swap in your own Okta domain and authorization server ID. These values apply whether you enter them in the Claude Console wizard or send them to the Admin API.